**Q: I heard Claude for Legal added something called artifacts. What are those, and what was actually announced?**

Anthropic's changelog on claude.com announced that Claude for Legal now has a gallery of artifacts. In this context, an artifact is an interactive tool, such as a tracker or a dashboard, and the ones in the gallery are built for specific legal tasks. The changelog entry is titled "Claude for Legal gets a gallery of artifacts" and is filed under the Claude product, the Artifacts feature and the Legal department. Matter board and Cite check are two of the tools it names. Each artifact opens with an example that a user can adapt with their own data and connectors.